Amateur astronomers log a night's observations with an assistant on Claude Haiku 5.5. The app summarizes the early evening in its own code but keeps the latest exchanges word for word, since users say things like "same eyepiece as before". The kept exchanges now trigger rejected reasoning.

Under preserved thinking, the Claude API checks each `thinking` block against the messages that preceded it, and the summary has replaced those messages. When client-side compaction keeps a verbatim tail, strip the `thinking` and `redacted_thinking` blocks from the retained turns. Text and tool calls stay.

The strip must be a deterministic function of the stored compacted transcript: every assistant turn older than the compaction boundary goes out without thinking. A rule based on that stored boundary produces identical bytes on each later request and after the app restarts, which an in-memory decision cannot guarantee.